**Decision Guide: Cloud Sessions or Your Own Sandboxed Agent**

Anthropic's releases of October 8, 2025 included Claude Code on the web and an open source sandbox runtime. They suit different situations.

**Choose Claude Code on the web if you want Claude Code to run in the cloud.** Every session gets an isolated sandbox in which Claude Code has full access to its server. Sensitive credentials, with git credentials and signing keys as Anthropic's examples, are designed to stay out of that environment, so that a compromise of the code running there does not expose the user to further harm.

**Check how git works there if your workflow depends on GitHub.** A custom proxy service handles all git interactions. The git client in the sandbox authenticates to it using a custom-built scoped credential. Before anything reaches GitHub, the proxy verifies that credential, inspects the contents of the interaction (confirming, for instance, that a push targets only the configured branch), and attaches the right authentication token.

**Choose the sandbox runtime if you are confining something you built or run yourself.** Introduced as an open source research preview, it can sandbox arbitrary processes, agents and MCP servers. You define exactly which directories and network hosts are accessible, with no container to spin up and manage.

**Consider the open source code if you develop agents at another company.** Anthropic open sourced its sandboxing code so that other teams could more easily build safer agents, and said it believes other AI companies should consider adopting the technology to strengthen the security posture of their own agents.